**Using claude.ai and the Claude API with one email address**

Someone who uses Claude at claude.ai and also wants access to the Workbench and the Claude API can do both under a single email address. Sharing an address doesn't merge anything, because two separate accounts are involved. Use at claude.ai goes through a Claude account, and Workbench and API access goes through a Claude Console account.